Among Haiku models, claude-haiku-5-5 alone can run memory curation in Claude Managed Agents. The Sonnet options are claude-sonnet-5-6, claude-sonnet-5-5, claude-sonnet-5 and claude-sonnet-4-6. Opus contributes claude-opus-5-6, claude-opus-5-5, claude-opus-5, claude-opus-4-8 and claude-opus-4-7, and Fable contributes claude-fable-5-2, claude-fable-5-1 and claude-fable-5. Whichever one is picked executes the pipeline of a dream, the research preview job on the Claude API that reorganizes a memory store, and it is passed as `model` when the dream is created, for instance in Python:

```python
model="claude-haiku-5-5"
```